**Finding the most recently created tunnel**

To find the newest tunnel through the Claude API, look at the start of the first page of results: later `created_at` timestamps come before earlier ones. This descending order by creation time is how the List Tunnels endpoint, `GET /v1/tunnels`, returns tunnels. Archived tunnels are left out unless `include_archived` is set. The Tunnels API is in research preview, needs `anthropic-beta: mcp-tunnels-2026-06-22`, and can change with no deprecation period.